The Abency plugin, which connects Claude to a marketing agency, has two Canva tools in its marketplace tool list: `canva_list_designs` and `canva_export_design`. The same list also contains `get_brand`, `get_connections`, `get_work_order` and `hours_summary`. These six appear next to the plugin's tools for social media posts, keywords, Google Search Console and advertising analysis.